Tomasz runs a two-person studio that has just taken a contract to build an application on the Solana blockchain. He already works with Claude every day, and he wants to know whether there is a ready-made add-on aimed at Solana development.

There is one in the Claude plugin marketplace, called Helius. Its listing sits at claude.com/marketplace/plugins/helius, and its description opens with the words "Build on Solana with Helius." That line matches his situation directly, because the plugin is meant for developers who are building on Solana with Helius.

To follow up, Tomasz goes to that address. The listing has an "Install in" entry and a "Plugin source" entry, and it showed an install count of 674 when this was written. He reads the description there before deciding whether the Helius plugin belongs in his studio's setup for the contract.